The lead-finder skill in Anthropic's Small Business plugin builds an Ideal Customer Profile by comparing the top and bottom 25% of customers, ranked by value, across every dimension available. Its guide lists industry or trade; company size (employees, locations, revenue band); geography (distance from the owner, urban or rural); how the customers arrived (referral, search, ads, walk-in); what they bought first; and the season or month they arrived.